**Finding which document a Claude citation refers to**

To match a citation in a Claude Messages API response to its document, collect every `document` content block in the request, going through all messages in order, and number them starting at zero. The position in that single combined list is what the citation reports as `document_index`. A value of `0` therefore means the first document in the whole request. Code that numbers only the documents in the latest message would look up the wrong one when earlier messages also contain documents.